The Appendix closes every Business Pulse report built from the business-pulse output template in Anthropic's Small Business plugin. It has four labeled fields. **Window** gives the date range. **Sources pulled** lists the connectors, meaning linked tools, that returned data. **Sources unavailable** lists the ones that did not contribute, each with a reason such as an auth error or not being connected. **Thresholds used** notes any TODO thresholds that are still defaults.